The install name decides how the removal commands for a Claude Enterprise MCP tunnel are written. Helm commands assume the name `mcp-tunnel` and the file `values.yaml`. If an install has another install name, that name replaces `mcp-tunnel` in each of its steps and commands, on linked pages too. Both stopping the tunnel stack and deleting its credentials are done with the install's own cluster context, name and directory, and Docker Compose commands are run in the install's deployment directory.